Tidio, the company behind the Lyro customer service agent, developed a system of agents, meaning different Claude instances that work together behind the scenes. CTO Marcin Gwizdała described it in Anthropic's customer story: "One agent rates the conversation, another summarizes it, creating a network of specialized AI processes." Rating and summarizing are the two roles he gave as examples.